The recommended order of deployment for Claude Desktop in a Claude for Government fleet rollout is configuration profile first, app second, wherever that is possible. The profile is the set of managed keys, such as `bootstrapUrl`, that a device management system pushes to each device. With it already in place, the first launch opens directly on the Claude for Government sign-in screen, and the user has no chance to sign in to claude.ai by mistake. Claude Desktop reads managed configuration at launch, so a profile changed while the app is running requires a full quit, including from the menu bar or system tray, and a reopen.